**Bring your own client** is the **OAuth** setting under which Claude Desktop can sign a user in to a managed MCP server (a server that an administrator configures for the organization) without a click. The no-click sign-in requires Claude Desktop 20.10192.0 or later and one of two keys in the server's OAuth settings, `oauth.autoConnect` or `oauth.enterpriseManaged`. Releases before 20.10192.0 ignore both keys, so users on those releases still click to sign in.